On Claude Platform on AWS and on Claude Models on Google Cloud (Anthropic managed), Enterprise Frontier Safeguards demands your own bucket as the destination for Transcripts (readable prompt and response copies) and Safety Cases. A workspace on Claude Platform may go without one. In this beta feature, the setting that tells Anthropic where to send both kinds of data is **Safety Case and Transcript storage**.